Leila administers Claude Code for a games studio and is moving the asset-lookup MCP server to a new address mid-afternoon. She has drafted a message asking forty developers to quit and reopen their sessions.

The message isn't needed for interactive sessions. The studio provides the server through `managedMcpServers`, a managed setting available in Claude Code v2.1.259 or later, and interactive sessions that are already open apply edits to that key:

- A changed entry makes the session reconnect using the new definition.
- An added server connects when the updated settings arrive, with no restart.
- A removed server is disconnected once the session reads the changed settings.

One exception affects removal. A non-interactive run started with `-p` holds on to a removed server until that run ends, so Leila should expect in-progress `claude -p` jobs to keep a server she has deleted.